Priya runs support tooling at a logistics firm. Her script starts agent sessions one by one, and each time she pastes in the same agent, the same container setup and the same opening message. She wants to record that combination once.

The beta Managed Agents part of the Claude API has an object for this, called a deployment. She creates one with the Create Deployment endpoint:

```
POST /v1/deployments
```

A deployment names an agent, an environment (the container configuration) and a list of initial events. Those settings apply to the sessions created from the deployment. The endpoint accepts three headers, all optional: `anthropic-version`, `anthropic-beta` (an array of beta values) and `anthropic-workspace-id`. Priya moves her repeated agent, environment and opening message into the request body of this one call.